# Troubleshooting: Claude Code Remote Control sessions

**A red "/rc failed" label stays in the footer.**
This indicator marks a Remote Control connection failure. Claude Code 2.1.178 (June 15, 2026) made it persistent. The same release expanded the "not yet enabled" error, which began stating whether the cause was a gate, a check failure, stale entitlement or org policy, so read that message before trying fixes.

**The screen says "Waiting for API response · will retry in …".**
That is the stream-stall hint, which concerns the API response. Version 2.1.185 (June 20, 2026) gave it this wording in place of "No response from API · Retrying in …" and made it appear after 20 seconds of silence rather than 10. Earlier, 2.1.181 (June 17, 2026) made API connection drops in the middle of thinking retry automatically instead of showing "Connection closed while thinking".

**Your phone gets push notifications while you sit at the computer.**
Version 2.1.181 added the `CLAUDE_CLIENT_PRESENCE_FILE` environment variable. Point it at a marker file to suppress mobile push notifications while you are at the machine:

```bash
export CLAUDE_CLIENT_PRESENCE_FILE=/path/to/marker
```

**Commits and PRs carry a claude.ai session link you don't want.**
The `attribution.sessionUrl` setting, added in 2.1.183 (June 19, 2026), omits that link from commits and PRs in web and Remote Control sessions.

**You need to change a setting from the remote side.**
Type it at the prompt with the `/config key=value` syntax, for example `/config thinking=false`. It arrived in 2.1.181 with support for Remote Control as well as interactive and print (`-p`) modes. From 2.1.183, `/config --help` lists the available shorthand keys.